**Q: When structured outputs left beta, was that for every Claude model on every platform?**

No, the January 29, 2026 release was narrower than that. Structured outputs, the feature that guarantees Claude's responses conform to a schema, left beta on the Claude API for three models: Claude Sonnet 4.5, Claude Opus 4.5, and Claude Haiku 4.5. Claude Haiku 4.5 was a fairly recent addition, having gained structured outputs support on December 4, 2025. As for platforms, the feature remained in beta on Amazon Bedrock and Microsoft Foundry on that January date. The Claude API release also brought expanded schema support, improved grammar compilation latency, and a simpler integration path that required no beta header.